**Questions and Answers: Limiting a Compromised Agent at the Advanced Tier**

Anthropic's guide "Zero Trust for AI agents" reserves its Advanced tier for environments such as highly regulated industries and national security applications, and calls it aspirational for most organizations. The answers below reflect the guide's positions.

*Can credentials be taken from a compromised host?*
The Advanced control for service authentication is designed to stop that. With hardware-bound credentials and attested issuance, authentication material is bound to hardware identity so it cannot be exfiltrated. Attested hardware underlies every service-to-service call, calls between production services included.

*What happens if an agent is compromised partway through a session?*
Continuous authorization with real-time policy evaluation checks each action instead of deciding once at session start. Threat intelligence and behavioral analytics feed the decision, and a change in risk indicators triggers immediate revocation. An agent that fails a challenge can lose its credentials at that moment.

*Does the agent keep elevated permissions between tasks?*
It does not under Just-In-Time (JIT) and Just-Enough-Administration (JEA) with automatic expiration. Permissions arrive only at the moment of need, cover specific resources for specific durations, and are revoked automatically on task completion or timeout. No standing access remains beyond what is actively needed.

*Are these access controls enough by themselves?*
No. Even with perfect access controls, a compromised agent can use the permissions it was granted to attack adjacent systems. The guide therefore adds resource boundaries, isolation mechanisms that contain the blast radius by preventing lateral movement between agents and limiting what a compromised agent can reach.